**Q: We wrote an SDK worker a while back and pinned the version. If we use it with our self-hosted Claude Managed Agents server, I assume approvals and tool policies still hold?**

They may not, so rebuild the worker on the latest version of the official SDK. An SDK worker is a process built with the SDK that executes a session's tool calls, and how it treats those calls depends on the SDK version.

On the latest version, the worker holds a tool call that needs approval until the approval comes, and it never runs a call that a policy denies. A worker built on an earlier version runs every tool call the moment it arrives. With your older pin, a call could therefore run without waiting for its approval.